**The built-in way to add a second reviewer for Claude Tag**

A team that wants two sets of eyes on Claude's changes, and accepts the same bar for human-authored pull requests, doesn't have to build a custom check. GitHub already offers the control in branch protection rules and rulesets, configured on every branch that Claude Tag targets with pull requests. It closes the gap in which the requester alone approves Claude's work. Turn on dismissal of stale approvals alongside it. The setting is to require two approving reviews.